**`secrets,` in the step 6 resource list**

`secrets,` is the part of the owner-reference loop, step 6 of moving self-hosted Claude Managed Agents to `v1beta1`, that you omit when an admission policy refuses Secret edits. The loop becomes:

```bash
for object in $(kubectl -n cma get pvc,pods,services -o jsonpath='{range .items[?(@.metadata.ownerReferences[0].apiVersion=="agents.x-k8s.io/v1alpha1")]}{.kind}/{.metadata.name} {end}'); do
  kubectl -n cma patch "$object" --type=json -p '[{"op":"replace","path":"/metadata/ownerReferences/0/apiVersion","value":"agents.x-k8s.io/v1beta1"}]'
done
```

Omitting it creates a recurring task. Each time a sandbox from before the move is deleted, delete the Secrets whose names start with `<sandbox-name>-nonce`, or its session can't get a new sandbox.